**Code review: paging through Claude Tag Slack channels**

A pull request fetches set-up channels from the List Slack Channels endpoint of the Claude API's beta Claude Tag organization API. Its first request sends `include_inherited=true`. This is its second request:

```bash
curl -G https://api.anthropic.com/v1/organizations/claude_tag/slack_channels \
    -H 'anthropic-version: 2026-10-21' \
    -H 'anthropic-beta: experimental-claude-tag-2026-10-21' \
    -H "Authorization: Bearer $ANTHROPIC_API_KEY" \
    -d 'slack_workspace_id=T0123ABCD' \
    -d 'limit=250' \
    -d 'page=2'
```

The URL, the three headers and the use of `-G`, which makes curl send `-d` values as query parameters, all match the documented call. Three things need to change.

First, `limit=250` is out of range. The number of items per page runs from 1 to 100, and it is 20 when the parameter is omitted.

Second, `page` is not a page number. It takes an opaque cursor, which is the `next_page` value from a previous response.

Third, `include_inherited` has disappeared. A cursor resumes only a request with the same `include_inherited`, so the follow-up has to send `true` again.

The corrected request, with the cursor stored in `NEXT_PAGE`:

```bash
curl -G https://api.anthropic.com/v1/organizations/claude_tag/slack_channels \
    -H 'anthropic-version: 2026-10-21' \
    -H 'anthropic-beta: experimental-claude-tag-2026-10-21' \
    -H "Authorization: Bearer $ANTHROPIC_API_KEY" \
    -d 'slack_workspace_id=T0123ABCD' \
    -d 'include_inherited=true' \
    -d 'limit=100' \
    --data-urlencode "page=$NEXT_PAGE"
```

For the surrounding loop, each response supplies `data`, an array of `BetaClaudeTagSlackChannel` objects with the newest first, plus `next_page`. The loop should append `data` to its results and stop when `next_page` is null, which marks the last page.